**Q: All I have is a customer's `uprof_` ID, and I need the IDs of their Enterprise Frontier Safeguards buckets. Do I have to hand-roll the HTTP call in Python?**

No, the Anthropic Python SDK has a method for it under `client.beta.organization`. The Claude Admin API calls these registered buckets External Storage, so the resource is `external_storage`:

```python
client = anthropic.Anthropic()

storages = client.beta.organization.external_storage.list(
    user_profile_ids=["uprof_011CZkZCu8hGbp5mYRQgUmz9"],
)

for storage in storages:
    print(storage.id)
```

Replace the sample ID with your customer's user profile ID. The `user_profile_ids` argument is a list even for one customer, and it holds up to 10 IDs. The loop prints the `id` of each matching bucket. This call corresponds to `GET /v1/organizations/external_storage`, so the client needs a credential for the Admin API.